Sensitivity label blocking, the beta feature that keeps Claude from working with Microsoft 365 content carrying chosen Microsoft Purview labels, is managed by an Owner or Primary Owner on an Enterprise plan. A custom role with Owner access works as well. Two roles can't manage the labels: the Admin role, and a custom role that has only the Privacy permission.